**Avoiding a hard-coded list of browser action names**

*I'm matching response blocks against a list of names: navigate, screenshot, left_click and so on. It goes stale whenever I add a method to my driver. Is there a cleaner test?*

Match on the toolset instead. With the beta browser toolset in Anthropic's Python and TypeScript SDKs, a `tool_use` block belongs to your driver when its `toolset_name` equals the driver's own. Filter `response.content` on both conditions, where `browser` is your driver instance:

```python
calls = [
    block
    for block in response.content
    if block.type == "tool_use" and block.toolset_name == browser.toolset_name
]
```

```typescript
const calls = response.content.filter(
  (block): block is Anthropic.Beta.BetaToolUseBlock =>
    block.type === "tool_use" && block.toolset_name === browser.toolsetName
);
```

Watch the casing in TypeScript: the block's field is `toolset_name`, while the driver's property is `toolsetName`.